**Q: I'm nervous about holding back an effort increase and a new tool until after compaction just to protect the cache. Won't my agent's results get worse while it waits?**

They didn't in Anthropic's test. A long issue-triage agent on Claude Sonnet 5, using the 5-minute prompt cache, ran three ways with five sessions each: no changes at default effort, a low-to-default effort switch and one added tool mid-session, and the same two changes on the first request after compaction (the step that summarizes the context). All three averaged 14.2 of 20 labels correct. Cost was what differed: $0.81 USD per session unchanged, $0.95 USD mid-session, and $0.75 USD after compaction. That last figure beats the baseline because of its early low-effort requests and some second compactions in the baseline, not because of caching.